# Decision guide: which `source` should a Claude Code marketplace entry use?

Each plugin entry in a Claude Code `marketplace.json` has a `source` that tells Claude Code where to fetch that one plugin. The deciding question is where the plugin's files are stored. Most marketplace owners use one of the first three answers.

**Are the files inside the marketplace directory itself?** Use a relative path string.

```json
"source": "./plugins/my-first-plugin"
```

**Is the plugin a GitHub repository of its own?** Use a `github` source object.

```json
"source": { "source": "github", "repo": "your-org/my-first-plugin" }
```

**Is the plugin a subdirectory of some other repository, such as a monorepo?** Use `git-subdir`. Its `url` accepts either a git URL or the `owner/repo` shorthand for GitHub.

```json
"source": { "source": "git-subdir", "url": "your-org/monorepo", "path": "tools/my-first-plugin" }
```

If none of those describes the plugin, four more source types exist:

| The plugin is | Source type |
| :- | :- |
| A git repository identified by URL, on any host | `url` |
| A zip file downloaded over HTTPS | `archive` |
| An npm package | `npm` |
| A directory produced by running a command on the machine where the plugin is installed | `command` |

After choosing a type, consider whether to fix the version that gets fetched. A git-based source can be pinned to a `ref` or to a `sha`.